**Is running `spire-server entry create` by hand the only way to register workloads?**

*We'd like to declare our Claude API workloads as Kubernetes resources if that's possible.*

It is possible when your cluster runs spire-controller-manager. In that case you can declare SPIRE registration entries through the `ClusterSPIFFEID` custom resource and skip direct calls to `spire-server entry create`.

The requirement for Claude API Workload Identity Federation (WIF) stays the same either way. Each calling workload needs a registration entry that maps its runtime selectors to a SPIFFE ID, an identity URI like `spiffe://prod.example.com/ns/inference/sa/worker`. That ID then goes into the `subject_prefix` of the Anthropic federation rule, whether the entry came from the custom resource or the command line.